`execute_sql` is the tool in the geo-distributed database example of Model Context Protocol (MCP) proposal SEP-2243 (created 2026-02-04, Final; a historical record, with the current specification authoritative). Its `inputSchema` gives the string parameter `region` the annotation `"x-mcp-header": "Region"`. A Streamable HTTP call mirrors the value into a header and keeps it in the body:

```http
POST /mcp HTTP/1.1
Content-Type: application/json
Mcp-Session-Id: 1f3a4b5c-6d7e-8f9a-0b1c-2d3e4f5a6b7c
Mcp-Method: tools/call
Mcp-Name: execute_sql
Mcp-Param-Region: us-west1

{
  "jsonrpc": "2.0",
  "id": 1,
  "method": "tools/call",
  "params": {
    "name": "execute_sql",
    "arguments": {
      "region": "us-west1",
      "query": "SELECT * FROM users"
    }
  }
}
```